Kepler trained its own specialized models for recall. Some of them use Claude as the foundation, and some are proprietary to Kepler. According to Anthropic's April 30, 2026 article on the company, these models scored 94% accuracy on tasks like mapping financial statement labels to standardized taxonomy codes. Other models achieved 38-46% accuracy, the article reports.